**How high usage shows up in streaming and non-streaming Claude API calls**

When usage of the Claude API is high, the error an application sees depends on whether it is streaming. A non-streaming request corresponds to HTTP error code 529. A streamed response may instead carry an error event, and the name of that error is `overloaded_error`. The Claude Cookbook's retrieval augmented generation guide recorded this pairing in its evaluation data on July 2, 2024.